**Q: Do I need my own cron box to run a Claude Managed Agents agent every morning?**

No. Scheduling is native to Claude Managed Agents, Anthropic's hosted agent harness. You create a scheduled deployment with `POST /v1/deployments`, and it starts sessions on a recurring schedule with no external scheduler. The request carries a cron expression and a timezone in this shape:

```
schedule:{type:"cron", expression, timezone}
```

The expression is standard 5-field POSIX cron, and `timezone` is an IANA id. The documentation is at `/managed-agents/scheduled-deployments`. The author of `cma-primitives.md`, the primitives inventory in the anthropics/launch-your-agent repository, recorded that the `/deployments` docs path returned a 404. That dead path misled their first pass, which they later corrected.